After hearing about an AI-made model of Notre-Dame, a museum curator wants to know who made it, whether the whole cathedral exists, and whether museums could build on it. The project is Tekton, winner of Anthropic's Claude Opus 4.8 Build Day hackathon on June 13, 2026. Its creators met a month earlier at a Code with Claude event. Holly Tang, a designer who has been helping with Austin Burgess's startup Pearl, had prototyped a single reconstruction, and Burgess scaled it to work on any building, end to end. They worked in stages: first the spire rendering at scale, then finer detail, then expansion toward the rest of the structure. Time ran out before the full cathedral was done. As of June 2026, they wanted to make Tekton open source for museums, historians, nonprofits and governments.